The assistant-ui × Claude Managed Agents quickstart lives at `managed-agents/assistant-ui` in the GitHub repository anthropics/claude-quickstarts. It is a Next.js chat app with two halves. The assistant-ui library renders everything on screen, and each conversation is backed by one Managed Agents session that runs a spreadsheet analyst agent. The app has no database, and its sidebar is simply the list of sessions.